**My understanding is that even if I tell Claude I trust it, it still isn't supposed to build me an automation that emails customers or pays bills with no check-in. Right?**

Right. The build-agent skill in Anthropic's Small Business plugin turns an owner's repeated task into a named skill, and it sets a firm limit on what Claude may build. The rule reads: "Do not build something that sends or spends without approval gates." It adds that this holds "Ever, regardless of what the owner asks for." An approval gate is a checkpoint where the skill waits for the owner to approve before going on. A skill that emails customers or pays a bill is therefore supposed to include one, even when the owner asks to leave it out.